**Q: My understanding is that dropping genes seen in only a handful of cells isn't just about speed, and that it also cleans up noise. Is that right?**

That's right. The scverse QC guidelines in the single-cell-rna-qc skill of Anthropic's bio-research plugin list three benefits of filtering out rarely detected genes from single-cell RNA-seq data: the dataset gets smaller, computation gets faster, and noisy genes are removed. The recommended step is to remove genes detected in fewer than 20 cells once cell filtering is complete. The guidelines also note the trade-off that very rare markers may be lost, and they suggest a cutoff of 10 cells for studies of rare populations.